**Decision guide: instructions, code or resources in an Agent Skill?**

Beyond its main `SKILL.md` file, an Agent Skill (a directory of material that extends what Claude can do) can bundle three types of content. Each has its own strength, so the choice depends on what the material has to accomplish.

*Choose instructions when Claude needs flexible guidance.* A specialized workflow, such as how to approach form filling, belongs in an additional Markdown file like `FORMS.md` or `REFERENCE.md`. The text enters Claude's context when Claude reads the file.

*Choose code when the operation must be reliable.* Executable scripts like `fill_form.py` or `validate.py` provide deterministic operations. Claude runs them with bash, and their code stays out of the context window. When Claude runs `validate_form.py`, the only tokens spent are for what the script outputs, such as "Validation passed" or a specific error message. That is far more efficient than having Claude write equivalent code in the middle of a task.

*Choose resources when Claude needs to look up facts.* Database schemas, API documentation, templates and examples all fall in this group.

A follow-up question is how much material is too much. For bundled content there is no practical limit, because a file consumes context only once it is accessed. Comprehensive API documentation, a large dataset or an extensive collection of examples can ship inside the Skill, and whatever goes unused carries no context penalty.

For a form-processing Skill, these rules put advice on approaching forms in a Markdown guide, the validation check in a script, and blank templates among the resources.